# Key inventory exercise: what each credential can do in the Claude Compliance API

A team under one parent organization finds four keys in its secret store and wants to remove an unused project in the new projects experience. The project lives in organization B.

**Key 1: a Console Admin API key (`sk-ant-admin01-...`) from the Admin keys page in the Claude Console.** It cannot hold `read:compliance_user_data`, so user-data endpoints such as projects answer with a 403 `permission_error`. If it was created while the Compliance API was enabled, its use here is the Activity Feed at `GET /v1/compliance/activities`.

**Key 2: a Compliance Access Key with `delete:compliance_user_data`, created in claude.ai after June 2026 in organization A.** Its deletes of these projects are confined to organization A. Aimed at B's project, it can get a 403 that has no `error.details.error_code` and a message starting `Your API key can delete this kind of`. The team should resend with a key that covers only organization B.

**Key 3: a key created at admin.claude.com with the delete scope.** It can delete such projects in any organization under the parent, B included. An organization's compliance settings may still refuse the call with a 403.

**Key 4: an older key with the delete scope that works across all organizations.** Most keys of this kind share Key 3's reach, but some do not, and the same refusal by settings applies.

Key 1 is ruled out, and Key 2 points at the wrong organization. Key 3 has the reach for B's project, and Key 4 probably does. None of the four is a key covering only organization B, which the team would need after the no-code 403.